**MCP has tools, resources and prompts, and I can't tell which one my feature should be. What's the difference?**

They differ in who uses them and for what. A resource exposes read-only data at a URI, and the client application reads it and attaches it as context. A prompt is a message template that a user invokes by name. Tools are for anything the model should call, including operations with side effects. A list of teams at `example://teams` fits a resource, a "Team report" template fits a prompt, and a data export that the model should be able to start fits a tool. In v2 of the MCP TypeScript SDK, you add them with `registerResource`, `registerPrompt` and `registerTool`.